The string `anthropic-efs-` should stay out of the name and path of any IAM role that a customer creates to use an Enterprise Frontier Safeguards (EFS) S3 bucket, including the role that deploys Anthropic's CloudFormation template. Two bucket policy statements deny `s3:*` based on it. `OnlyThisStacksAnthropicRoles` refuses any `role/anthropic-efs-*` unless it matches `anthropic-efs-${RoleDigest}-*` in the bucket's own AWS account (RoleDigest being the stack's 20-character value). `NoAnthropicRoleUnderAPath` refuses any principal matching `role/*/anthropic-efs-*`.